New entries belong at the very top of a changelog. A release-notes bot for a mobile app handled that by having Claude rewrite the entire file for every version, just to add three lines.

The Claude API's text editor tool (`text_editor_20250728`) has an `insert` command for adding text at a position. It takes `path`, `insert_line` and `insert_text`, and places `insert_text` after line `insert_line`. A value of `0` means the beginning of the file, so a `tool_use.input` for the changelog looks like this:

```json
{"command": "insert", "path": "CHANGELOG.md", "insert_line": 0, "insert_text": "## Next release\n- Faster sync\n"}
```

Because the text goes after the given line, an `insert_line` of `1` would put it below the first line instead. The bot's own code performs the write, and it must first resolve `path` and verify that it remains within the project root.